Anthropic's Viaweb test, in which Claude 2.1 correctly answered a question about a line original to a Paul Graham essay, led Anthropic to a conclusion in December 2023. It believed Claude 2.1 was much more reluctant to answer when a sentence seemed out of place in a longer context, and more likely in that case to claim it could not answer from the context given. Anthropic noted that evaluations targeted at real-world long context retrieval tasks had not captured this cause of reluctance.